An engineering manager at a logistics firm has one junior programmer who began using Claude last month and one senior engineer who has built with it for much longer. He wonders whether a single Anthropic event could suit both of them, and himself too.

By Anthropic's description, Code with Claude covers all three. It is designed for software developers, engineers and technical leaders who are building with AI. Anthropic says that people who are just getting started with Claude and people who are experienced builders will both find sessions tailored to their level. The manager should keep the companion event separate in his mind: Code with Claude: Extended, scheduled in Tokyo for 11 June 2026, was a second day just for independent developers and early-stage founders.